**I assumed the nonprofit version of Claude is a cut-down tier with weaker models. Is that the trade-off for the lower price?**

No. Claude for nonprofits is available on the Team and Enterprise plans at nonprofit pricing, and both plans give you access to the same models as the standard Team and Enterprise plans. The lower price doesn't reduce model access.

One condition to plan around is the seat count: there is a minimum of 2 seats for teams under 150. Current prices are listed on Anthropic's nonprofit solutions page, and Enterprise pricing comes from Anthropic's sales team.